**`C2` or `B`: two drawing-based paths compared**

In the claude-for-manufacturing plugin (anthropics/claude-plugins-official), each line of the intake form has a `geometry_path` that says how the part's shape reaches the estimate. It is classified from `geometry_inputs`, the list of every file or statement the shape could be read from. Each entry has a `name`, a `type`, a `revision` and a `source_ref`, and `type` is one of `drawing_pdf`, `drawing_image`, `drawing_text`, `step`, `other_3d`, `text_spec` or `prior_part_ref`. The list is required, and an empty one declares that the package has no geometry.

Two paths both begin with a drawing.

| | `C2` | `B` |
|---|---|---|
| Package holds | A drawing as PDF, image or text extract | A drawing plus a different prior part whose CAD model is named as the starting point |
| Design step | The part is built from the drawing | The prior model is opened, changed and saved as a new document |
| Notes | The normal case | The prior model is never overwritten, and without it `rfq-to-quote` runs the line as `C2` and says so |

The case that can be mistaken for `B` is a new revision of a part the plant has made before. That line is `C2`, because the drawing is the geometry. The earlier revision counts as history: its routing and actuals are handled at step 6, and a superseded routing is not a model to adapt. Intake cannot see the CAD vault, so if a prior model turns up later, the `rfq-to-quote` skill reclassifies the line at step 7 and reports the change.

Neither path covers a STEP or other 3D file sent without a drawing. That is `C1`, where the file is imported and read, nothing is generated, and STEP import remains unverified.